A bioengineer is deciding whether to spend a year building a new piece of lab hardware. It would be fun to make, but she suspects only a few groups would want it, and those groups already manage without it.

The Technology Development framework in the Optimization Function Selection skill of Anthropic's bio-research plugin tests such ideas on two axes: how widely the tool will be used and how critical it is for the application. A high score on either is sufficient. Its "Critical Rule," however, is that a tool that won't be widely used and isn't critical for an application probably isn't worth building, which is the position she fears.

Four key questions help her check. How many labs would adopt this? For what fraction of experiments is it the enabling technology? What becomes possible that wasn't before? How hard is it to implement?